**CPU-efficient message processing that waits**

Efficient CPU usage in a Windows message loop can come from a call that blocks: with an empty queue it simply waits for the next message. The trade-off is low flexibility. A Zoom Windows SDK app needs such messages processed for its callbacks to fire, and the Zoom plugin's Windows message loop guide (in the anthropics/knowledge-work-plugins repository) assigns this waiting, efficient, less flexible behavior to `GetMessage`, the blocking counterpart of `PeekMessage`. The guide uses it as a loop condition:

```cpp
while (GetMessage(&msg, nullptr, 0, 0)) {
```